An engineer at a telehealth startup has audio events firing in her Windows app, but each one hands her an object pointer and she does not yet know how to get the sound or its properties out of it.

The object is `AudioRawData` from the Zoom Video SDK. The "Raw Audio Capture" example in the Zoom plugin, in Anthropic's knowledge-work-plugins repository, reads it with four methods:

```cpp
char* buffer = data->GetBuffer();
unsigned int length = data->GetBufferLen();
unsigned int sampleRate = data->GetSampleRate();
unsigned int channels = data->GetChannelNum();
```

`GetBuffer()` returns the PCM sample buffer as a `char*`. `GetBufferLen()` gives its length in bytes. `GetSampleRate()` returns the sample rate, usually 32000, and `GetChannelNum()` returns the channel count, 1 for mono or 2 for stereo. With the buffer and length she can write the audio out, and with the rate and channels she can record its format.